**I print `event.delta.text` for every delta from my Claude tool runner, yet the tool arguments never show up. Where are they?**

They arrive in a different delta type with a different field. When the TypeScript SDK's beta tool runner streams, a `content_block_delta` event holds either a `text_delta`, read through `event.delta.text`, or an `input_json_delta`, read through `event.delta.partial_json`. The second is a fragment of the tool's input.

```typescript
for await (const messageStream of runner) {
  for await (const event of messageStream) {
    if (event.type !== "content_block_delta") continue;
    if (event.delta.type === "text_delta") {
      process.stdout.write(event.delta.text);
    } else if (event.delta.type === "input_json_delta") {
      process.stdout.write(event.delta.partial_json);
    }
  }
}
```

Here `runner` comes from `client.beta.messages.toolRunner` with `stream: true`. Fragments arrive immediately when the tool has `eager_input_streaming: true`. Without that setting, the Claude API buffers each input parameter and the deltas come in one burst at the end.